**Decision Guide: Matching a Task to a Claude for Legal Artifact**

Anthropic's Claude for Legal gallery, introduced on October 28, 2026, offers artifacts, which are interactive tools that teams use and share in Claude. The starting material and the question usually point to one of them.

**A draft whose citations need checking.** Cite check compares the document with its sources. It flags mismatched quotes, wrong page numbers, and sources that fail to support the claim.

**One topic under many bodies of law.** Jurisdiction survey matrix puts a subject such as data breach notice rules into one table across states or countries, with links to the underlying law.

**Open work scattered across engagement letters, emails, or spreadsheets.** Matter board turns these into a single board of open matters, each showing its owner, next step, and next deadline.

**Rules that are still coming.** Regulatory horizon scan places upcoming regulations on a timeline according to the company's business and where it operates, ranks them by impact, and links to the sources.

**Contracts measured against company standards.** Playbook deviation board compares contracts with the company's standard terms, flags every clause that differs, and sends that clause to the person who approves exceptions.

**Particular terms across a set of contracts.** Tabular review builds a table of the terms the user asks about, such as severance or non-competes, and links to the exact language. It differs from Playbook deviation board in that it shows the requested terms rather than comparing contracts with standard terms.

**A subpoena to answer.** Subpoena Response Tool, built by PwC, turns a team's precedents, standard objections and templates into automated, audit-ready first drafts, so lawyers can focus on complex issues while responding faster.